Every time someone at a ticket-resale marketplace opens the internal status page, the browser triggers a fresh call for Claude token numbers and repeats it every five seconds. With a dozen tabs open, that adds up to a constant stream of requests.

The legacy Usage and Cost API, which reports usage and cost for Claude Console organizations, supports sustained polling at once per minute. Going faster is acceptable for short bursts, for example while downloading the pages of a paginated result, but not as a permanent rhythm. The fix is one background job that calls `/v1/organizations/usage_report/messages` no more than once a minute and stores the result, with all tabs reading that cached copy. Little is lost, because usage data typically takes up to about 30 minutes to appear.